Laravel Boost, a Laravel development toolkit plugin in the Claude marketplace, is used by asking Claude for help with Laravel-specific tasks. Its listing offers four example prompts: "generate a migration for a posts table with title and content columns", "create an Eloquent model with relationships", "set up API routes for a resource controller", and "run artisan commands to clear cache and optimize the application".